A video-editing company runs a nightly job that standardizes its Google Cloud Storage buckets: it adds cleanup rules, rewrites labels, and enables soft delete. One bucket in scope was built by `customer-bucket-setup-gcs.tf`.

Exclude that bucket from the job. It serves customer-owned storage, the Enterprise Frontier Safeguards (beta) feature on Claude Platform that keeps a workspace's Sealed Safety Data in your own cloud account. Altering what the file created can lose data or cut off Anthropic's access.

These changes are off limits:

- Adding a lifecycle rule that deletes objects.
- Disabling versioning.
- Editing or removing the rules, roles, grants, or labels that the file set up.
- Enabling soft delete, a retention policy, object retention, a default hold, or Requester Pays.

The bucket already has lifecycle rules, which delete each Sealed Safety Data object after it is 28 days old.